**Comparing ways to cut off a custom Claude for Android widget**

Custom widgets (beta on the Pro, Max, and Ultra plans) are home screen widgets that Claude makes for you in a chat. There are several ways to stop one from reaching your apps, and they differ in what they erase and what they leave running. Counts, lists, and other things you enter are saved only on the device where you entered them, with no sync and no copy in your backups.

| Action | What happens |
|---|---|
| Turn off the switch under Permissions | Access to Claude or a connected app ends, and the widget pauses until you tap "Allow" again. If it uses a connected app or a scheduled task's data, the Claude app asks first, because saved data is deleted. |
| Disconnect the app in Settings | A widget that uses the app loses its saved data. So does a widget whose scheduled task was set up to read that app, but the task keeps running. Data a task took from your other connected apps can stay until you delete the widget. |
| Delete the widget in the app | This takes back a website's access, and it usually deletes the widget's scheduled task too. |
| Remove it from the home screen | The scheduled task keeps running. |
| Sign out or uninstall Claude | What you entered is lost, yet the scheduled task keeps running. |

To find the Permissions switch, open the widget's page, tap the menu at the top, and tap "Permissions."

A scheduled task is what Claude sets up for content like a morning digest, and each run counts toward your usage limits. To stop it, delete it under Scheduled.